**Who should be in the room when we design our orgs and groups for Claude Enterprise?**

That is the Structure & Identity decision, and it calls for three kinds of people. The first is the administrator holding the Owner role. The second is whoever runs your identity provider (IdP), such as Okta, Microsoft Entra ID or Google Workspace. The third is anyone who knows what your directory can express, for example IT operations.

Bring them your proposed group structure along with the directory groups it relies on. Treat this list as a guide and not a rule: at some companies a single person covers several of these roles, such as an IT lead who is the Owner and also runs the IdP.